**Simplest curl to list chats with the Compliance API?**

Send a GET request to the List chats endpoint with a version header and your compliance API key:

```bash
curl https://api.anthropic.com/v1/compliance/apps/chats \
    -H 'anthropic-version: 2026-10-21' \
    -H "Authorization: Bearer $ANTHROPIC_COMPLIANCE_API_KEY"
```

Here the key is read from the `ANTHROPIC_COMPLIANCE_API_KEY` environment variable and sent as a Bearer token in the `Authorization` header. Because the call passes no query parameters, the defaults apply: up to 100 chats per page, sorted oldest first by `created_at`. Leaving out `user_ids[]` makes it an org-wide query. A successful call returns HTTP 200 with chat metadata in a `data` array.